Python chatbot code that has only run inside Streamlit has to become an API service before Claude can be deployed for real-time support chat. A developer can expose it over HTTP, so that a message such as a question about car insurance goes in and the complete Assistant response comes back. Wrapping the code this way can be done with, for example, FastAPI or Flask.